A department head believes in an idea for an internal coding agent but has no budget line for it and no new team to assign. He wonders whether anything serious can start that small. Herogen, Delivery Hero's autonomous software delivery agent, did. A Claude customer case study calls its origin scrappy and ties it to Delivery Hero's approach to intrapreneurship, meaning new ventures started inside an existing company. Rodrigue Schäfer, Vice President of Platform at Delivery Hero, staffed it with three people. "We had a strong belief in this product and the technology," he said. "We pulled in a principal engineer and two staff engineers and put them on this as a virtual team, self-funded within my organization." That group shipped a minimum viable product with one merged pull request in Q4 2025.